**Q: Does `version` on a Smart Reports template update mean the version before the edit? I was also counting from zero.**

Both assumptions need changing. On the `claude_insights_report_template_updated` activity in Claude's Compliance API feed (`GET /v1/compliance/activities`), `version` is the template's version number after the save. Numbering starts at 1 for the template's first save, and every later save adds one.

The activity is recorded when an organization admin saves changes to one of the organization's Smart Reports templates, which reports can be started from. It carries `template_id` and the required `version` number.

```json
{
  "type": "claude_insights_report_template_updated",
  "template_id": "itpl_01HX...",
  "version": 3
}
```

This excerpt omits other fields and shows the template's third save.